The Box Agent was tested on a real contract by a member of Box's internal team, who asked it to show redlines (marked-up changes) for moving the governing jurisdiction from New York to California. Anthropic's Box case study reports that the redline took 2 minutes instead of an afternoon of manual review. Darryl Sladden of Box said, "We just waited two minutes, and it output the entire document." According to him, the agent changed the state, the city and all the additional clauses that talked about court.